Before spending a weekend on a menu-description generator, a food truck owner who codes on the side wants to see one reply from Claude appear in her terminal. The smallest complete program for the Claude API with the Anthropic C# SDK fits in a single `Program.cs` and compiles as written:

```csharp
using System;
using Anthropic;
using Anthropic.Models.Messages;

AnthropicClient client = new();

var message = await client.Messages.Create(new MessageCreateParams
{
    Model = "claude-opus-5-6",
    MaxTokens = 1024,
    Messages = [ new UserMessageParam { Content = "Hello, Claude" } ],
});

Console.WriteLine(message);
```

Three `using` lines bring in the console, the client and the non-beta request types. `new()` builds a client that resolves credentials from the environment, such as `ANTHROPIC_API_KEY`. The file goes into a project made with `dotnet new console` and `dotnet add package Anthropic`, and `dotnet run` sends the greeting. Once it works, she can replace the greeting with her taco descriptions.